**`cursor_position` and `zoom` compared**

`cursor_position` and `zoom` are both members of Claude's `computer_toolset_20260801` toolset, and they differ in what goes in and what comes out. The first arrives with `"input": {}` and is answered with brief text giving the pointer's location in screenshot pixels, for example `X=512, Y=384`. The second arrives with a region, such as:

```json
{ "region": [100, 200, 400, 350] }
```

It asks to inspect that area at full resolution, and the four numbers are the top-left and bottom-right corners.